Authorized customers who want Verisk underwriting material inside Claude can get it through a plugin in the Claude marketplace. What it brings in is a select set of Verisk's underwriting content, insights, workflows and functionality, and the way of working with it is conversational. Access depends on being an authorized customer. The name of this plugin is Verisk Underwriting Intelligence.